Answers grounded in Rystad Energy's analysis instead of general web content are what the marketplace listing says one Claude connector delivers. A user puts a question in plain language, and Claude locates the Rystad documents most relevant to it, with dates and references. The connector that makes this search possible is called Ask Analytics.